Suppose an application sends the Claude API a long prompt repeatedly, and one character early in that prompt differs on a later request. All cached content following the changed character is invalidated, even if that later content is itself untouched. The size of the edit is irrelevant, because a single byte is enough. This behavior follows from the rule that governs Claude API prompt caching: it is a prefix match on the leading content of the prompt.